**`Sessions.Events.Send` and `Sessions.Events.List` in `client.Beta.Bedrock`**

`client.Beta.Bedrock.Sessions.Events.Send` sends events to a session with POST /v1/sessions/{session_id}/events and returns `*anthropic.BetaManagedAgentsSendBedrockSessionEvents`. `client.Beta.Bedrock.Sessions.Events.List` uses GET on that same path and returns the paginated `*pagination.PageCursor[anthropic.BetaManagedAgentsBedrockSessionEventUnion]`. Both beta methods of the Anthropic Go SDK take a `sessionID` string after the context and also return an `error`.

```go
client.Beta.Bedrock.Sessions.Events.Send(ctx context.Context, sessionID string, params anthropic.BetaBedrockSessionEventSendParams) (*anthropic.BetaManagedAgentsSendBedrockSessionEvents, error)
client.Beta.Bedrock.Sessions.Events.List(ctx context.Context, sessionID string, params anthropic.BetaBedrockSessionEventListParams) (*pagination.PageCursor[anthropic.BetaManagedAgentsBedrockSessionEventUnion], error)
```